Auditing an ad account, reviewing creative fatigue or wasted spend, producing Facebook Ads reports, and handling audiences or lead forms are among the jobs assigned to one part of Markifact's Claude plugin. That part operates on Meta Ads Manager through Markifact, and Instagram ads fall within its scope. In the Facebook Ads by Markifact plugin, it is the component named `facebook-ads`.